**I expected `evaluated_permission` to flip from `ask` to `allow` once I approved a custom tool call in Claude Managed Agents. It hasn't. Did my approval fail?**

The unchanged value tells you nothing about that, because a call you already approved still shows `ask`. The record of the approval is your `user.tool_confirmation` in the session's events.

When your client reconnects and finds an `ask`, have it look through the session's events for its earlier confirmation. If the confirmation is there, don't confirm again; send only the call's `user.custom_tool_result`. When you read the history with `events.list()`, count a confirmation only if it has a `processed_at`. One that lacks that field does not count as an approval.